**`strictPluginOnlyCustomization` and skills-directory plugins in Claude Code**

`strictPluginOnlyCustomization` is a setting in an organization's managed settings for Claude Code. It can block skills-directory plugins from loading as plugins. When that happens, Claude Code names the setting in its message:

```
won't load as a plugin because your organization's managed settings set "strictPluginOnlyCustomization"
```

The block comes from the organization's managed settings.